**Q: When I create a dream with the Anthropic TypeScript SDK, can it update the memory store I pass in, or can I have it make a new one?**

You can choose either. Version 0.117.0 of the Anthropic TypeScript SDK (2026-08-13) added `output_behavior` to dream creation. It selects between two results: creating a new memory store, or updating the input store in place.

Dreaming itself arrived about a month earlier, when version 0.111.0 (2026-07-10) added support for it. Releases 0.111.0 through 0.116.0 therefore support dreaming but predate `output_behavior`, so upgrade to 0.117.0 or later if you want to control where the output goes.